**If our people run Claude Desktop against our own inference provider, why does each of them need a Claude account? Are the two logins linked?**

With the Enterprise Admin Console, the Claude account has a narrow job: users are provisioned one only so that they can sign in and receive their settings. The two sign-ins stay separate in both directions. Claude Desktop never passes Claude account credentials or tokens to your inference provider. Going the other way, when users sign in to your provider, Anthropic doesn't hold the tokens that those sign-ins produce.